For Claude Fable 5.2, run ahead of its release, the effort setting changed cost more reliably than score on the 44 fully graded DeepResearch Bench II research tasks. Anthropic recorded 54.5% at `low` for $1.50 USD per task and 55.0% at `medium` for $2.20 USD. The task-by-task difference, taken before rounding, was 0.6 points with a 95% interval of -0.6 to 1.8. Moving from `low` to `high` added 3.3 points (1.7 to 4.9) and multiplied the cost by 3.2.